**Worked example: one skill, two versions, in a Claude organization's library**

Suppose that Priya is a member of an organization on the Claude Team plan and has built a skill that she wants her colleagues to use. Her organization's owners have set library publishing to Requires review in admin settings on claude.ai.

**Checking that the feature is available.** Anthropic's claude.com changelog announced that members can publish a skill or plugin they built to their organization's library. When the entry appeared, the feature was already generally available on the Team plan, so Priya could use it. Had her organization been on the Enterprise plan, the announced date was September 18.

**Submitting the first version.** Priya asks to publish her skill, and git is not required for this. Because the setting is Requires review, her request goes to the one queue that receives publishing requests. A colleague who asks to publish a plugin has that request sent to the same queue.

**After publication.** With the skill in the library, everyone in Priya's organization can find and use it.

**Releasing a second version.** Later Priya improves the skill and wants to publish a new version. Having an earlier version in the library does not exempt the update, since new versions of a published skill or plugin pass through the same publishing setting. If the owners still have Requires review selected, the request for the second version also goes to the queue.